On Anthropic's Cost Optimization page, a developer finds two things: current measured expectations for Claude API cost levers, and a recommendation for which model to start with. A cost lever is a change that lowers spend, such as prompt caching, batch processing or a different effort setting. The per-model figures change with each model release, so the live page overrides older copies of a number. Its measurements are directional rather than guaranteed, and a project confirms them through its own validation.